A reviewer has asked a cancer researcher whether her cell direction results would look the same with the older, standard method. She needs both versions in one figure. The veloVI reference in the scvi-tools skill of Anthropic's bio-research plugin, in the knowledge-work-plugins repository, compares veloVI with standard scVelo (imported as `scv`) for RNA velocity. It runs scVelo in dynamical mode, builds its velocity graph and draws two streamline plots side by side.

```python
scv.tl.velocity(adata, mode="dynamical")
scv.tl.velocity_graph(adata)

fig, axes = plt.subplots(1, 2, figsize=(12, 5))

scv.pl.velocity_embedding_stream(
    adata, basis="umap", ax=axes[0],
    title="scVelo", show=False
)

scv.pl.velocity_embedding_stream(
    adata, basis="umap", vkey="veloVI_velocity",
    ax=axes[1], title="veloVI", show=False
)

plt.tight_layout()
```

The first panel, titled scVelo, passes no `vkey`. The second panel selects the veloVI results with `vkey="veloVI_velocity"`, the layer where the veloVI velocities were stored.